The SDK span is the middle layer when Claude API calls are traced with OpenTelemetry from an application. It contains the API span, and it sits inside the application's own span if the Anthropic SDK was called from within that span. Making the SDK call inside one of your spans is what connects API spans to your traces. In Go, OpenTelemetry also needs `otel.SetTextMapPropagator(propagation.TraceContext{})`, since without a propagator API spans cannot join the trace.